**With message threads, do I still need to store the conversation myself? I hoped to stop once we moved our async tools onto `thread`.**

Keep storing it. In the Claude Messages API, a continue request that delivers a late result (output sent afterward for an earlier async call) can return a 404 error with the code `thread_not_found`. Plan for that on every such send, including on a thread you have just used. Some threads don't accept late results at all, and this error is the only signal.

Your own copy is what makes recovery possible: send a new create request, which starts a thread, replaying the conversation with the result included.